**Q: How does Windsor.ai for Search Ads decide that an ad group is wasting money? Only when it has zero conversions?**

Zero conversions is one of two tests. The `/wasted-spend` command in the Windsor.ai for Search Ads plugin for Claude finds ad groups that spend without converting, and it also finds ad groups that spend at more than twice the account's cost per conversion. An ad group can therefore have conversions and still appear, if its cost per conversion is above that threshold. The command covers ad groups on Google Ads, Microsoft Ads and Yahoo! JAPAN Ads, and the ad groups it finds are fixed after you approve.